A Slack message about a product running short needs to show which item it is, how much remains and what is happening next. In the StockPilot workshop, that last part is a closing line reading either `PO {{po_id}} placed for {{qty}} units (ETA {{eta}})`, which reports a purchase order, or `Awaiting review — {{reason}}`. It fills the final slot of this three-line format:

```
:warning: *Low stock* — {{sku}} ({{product_name}})
On hand: {{on_hand}} · Reorder point: {{reorder_point}} · Days of cover: {{days_cover}}
{{action_line}}
```

This format is the low-stock Slack alert template of the notify-templates skill.